`tool_use` and `tool_result` blocks belong to different roles in Claude Messages API tool use. The `tool_use` block, which is the call, goes in the `content` array of an `assistant` message. The `tool_result` block, which is the tool's output, goes in the `content` array of the `user` message that follows. Its own `content` field can be a plain string.

```json
{"role": "assistant", "content": [
  {"type": "tool_use", "id": "toolu_abc123", "name": "get_weather", "input": {"location": "Paris"}}
]},
{"role": "user", "content": [
  {"type": "tool_result", "tool_use_id": "toolu_abc123", "content": "72°F and sunny"}
]}
```